Before a first session can run in the NVIDIA OpenShell quickstart for Claude Managed Agents, an agent and a self-hosted environment have to exist. Their definitions are `./agents/openshell-demo.md` and `./environments/self-hosted.yaml`. The working directory matters: the tool that creates them walks whatever directory it receives, so the quickstart's own folder is correct and its parent is not. The plan can be previewed with `ant apply --dry-run .`. Creating both resources and writing `claude-lock.json` is the job of `ant apply --yes .`, which on repeat runs reports `Everything is up to date`.